**Investment memos in Claude: how the workflow fits together**

An investment memo is the written case for or against an investment, prepared for a firm's investment committee (IC). Producing one by hand usually means opening several browser tabs to collect figures, copying the metrics into a spreadsheet, and then building a formatted Word document from an empty page. Claude can carry out that whole sequence within a single conversation. The analyst asks questions of connected financial data platforms in natural language, Claude analyzes what comes back and cites its sources, and the output is a Word document ready for committee review.

The one required piece of setup is connectors. A connector gives Claude access to a financial data provider, which lets the memo rest on current data and spares the analyst from gathering metrics manually across several sources. Tools from financial partners are listed in the connector library in Claude's settings.

Two conditions govern who can run this workflow. It relies on capabilities available to Claude Enterprise customers. Separately, a financial data connector may require that the firm already holds a subscription or license with the underlying provider.

Firms that want more than data connections can look at Claude for Financial Services, which adds expanded services. It supplies specialized Skills for institutional-grade analysis and frameworks, including ones for financial analysis and valuation. It also includes expert implementation support, delivered through tailored onboarding, training and best practices.